A session that piles up many turns and tool calls eventually holds more history than a context window can take. One Claude Platform product shrinks that history to fit without the developer enabling anything, because its compaction, currently in beta, is always on. That product is Managed Agents. The opt-in edit `compact_20260112` belongs to the Messages API and isn't needed for a Managed Agents session to be compacted.